# Decision guide: what to give the MCP Inspector when you have a Server Card

A Server Card is a JSON description of a remote MCP server. A server publishes its own at `<mcp-url>/server-card`, and a domain can list several in an AI Catalog at `/.well-known/ai-catalog.json`. From version 2.21.0 on, the MCP Inspector web client can import from a card, check its hosting, and show it beside a live connection. For the first two jobs, open **Add Servers → Import from Server Card…**, whose single input is labeled **Card URL, MCP server URL, or domain**, and choose by what you hold.

| You have | Do this | Result |
| - | - | - |
| The card's URL | Enter it, **Fetch** | It is fetched as a card. |
| Only the MCP server's URL | Enter it, **Fetch** | It isn't a card, so `<url>/server-card` is tried once. The validation results name the URL that answered. |
| A domain, such as `example.com` | Enter it bare | `https://example.com/.well-known/ai-catalog.json` is looked up. |
| A local catalog | Enter `http://localhost:3000/.well-known/ai-catalog.json` | A URL with this ending is read as a catalog. |
| The card's JSON text | Paste it into **Import from registry config**, linked from the first step | Its remotes are configured the same way. |

If the goal is to test how a card is hosted, use the arrow on the **Fetch** split button to switch it to **Check**. This runs the hosting checks, with no import and no connection, on a card URL, a catalog URL or a domain. The MCP server's URL is the wrong input here, because **Check** examines a URL as typed and never appends `/server-card`.